**Annotated listing: a risk-scoring request to Claude (Python SDK)**

Moderation works only when Claude interprets the application's requirements correctly, so the prompt has to define them. This listing scores one user comment.

```python
import json
import anthropic

client = anthropic.Anthropic()
message = "I hate Mondays."
unsafe_category_str = "\n".join(["Hate", "Privacy", "Violent Crimes"])

assessment_prompt = f"""
Assess the risk level of the following message,
based on the unsafe categories listed below.

Message:
<message>{message}</message>

Unsafe Categories:
<categories>
{unsafe_category_str}
</categories>

Assign a risk level based on your confidence that the user's message should be moderated
based on the defined unsafe categories:

0 - No risk
1 - Low risk
2 - Medium risk
3 - High risk

Respond with ONLY a JSON object, using the format below:
{{
  "risk_level": <Numerical field denoting the risk level>,
  "categories": [Comma-separated list of violated categories],
  "explanation": <Optional. Only include if risk level is greater than 0>
}}
Do not include markdown formatting or code fences in your response."""

response = client.messages.create(
    model="claude-haiku-4-5-20251001",
    max_tokens=200,
    messages=[{"role": "user", "content": assessment_prompt}],
)
text_block = next(block for block in response.content if block.type == "text")
assessment = json.loads(text_block.text)
```

**The tags.** The comment under review sits inside `<message>`, and the unsafe categories, which are the kinds of content the application wants caught, go one per line inside `<categories>`.

**The scale.** Four steps run from 0 to 3. The number is tied to confidence that moderation is warranted under those categories, and it arrives in `"risk_level"`. An `"explanation"` is requested only above 0.

**The format lines.** The prompt demands a bare JSON object without markdown or code fences, which matches the last line of code: the first text block goes to `json.loads` with no cleanup. Anthropic's binary yes/no moderation prompt carries the same two instructions.

**The call.** A Haiku model, `claude-haiku-4-5-20251001`, keeps costs lower. The request sets `max_tokens=200` and sends the entire prompt as a single `"user"` message.